**A teammate told me to paste `claude-haiku-5-5` into our Amazon Bedrock config, same as on the Claude API. Is that right?**

Not for Bedrock. Amazon Bedrock identifies Claude Haiku 5.5 with a prefixed ID, and the prefix differs between its two endpoints.

On `bedrock-mantle`, change `anthropic.claude-haiku-4-5` to `anthropic.claude-haiku-5-5`.

On `bedrock-runtime`, change `global.anthropic.claude-haiku-4-5-20251001-v1:0` to `global.anthropic.claude-haiku-5-5`. The date and the `-v1:0` ending both go away. This endpoint also accepts a regional prefix in place of `global.`, for Claude Haiku 4.5 and Claude Haiku 5.5 alike.

Your teammate's unprefixed string is correct on Claude Platform on AWS, which is a separate platform from Amazon Bedrock. AWS's model card for Claude Haiku 5.5 lists the regions where each Bedrock endpoint serves the model.